`allowedPluginMarketplaces`, a third-party (3P) setting in Claude Desktop, accepted a new credential format in v2.9939.2 (2026-09-24). The `credentialHelper` of a `url` marketplace can print a JSON object of HTTP headers, in the same form that a managed MCP server's `headersHelper` prints. The app sends those headers on every request to that marketplace. The existing token and credential-line forms remained available.